The head of operations at a health technology company finds that her team's research steps are fixed and hard to spread across departments, and her developers want a smoother path from idea to release. Dr. Thomas Kelly, Co-Founder and CEO of Heidi Health, describes two Anthropic tools that his company used for problems like these. He says Claude's Agent SDK "unlocked a step-change in how we operate" by converting rigid research processes into "adaptive, compliant agents" that scale across Heidi Health. For development, Kelly credits Claude Code with streamlining the company's end-to-end workflow. He lists the results as faster execution, better alignment and a significant uplift in overall team productivity. His statement appears among the customer quotes on Anthropic's Claude healthcare solutions page.